The maintenance role, `anthropic-efs-${RoleDigest}-maintenance`, belongs to Anthropic's Enterprise Frontier Safeguards (EFS) CloudFormation template for a customer-held S3 bucket (RoleDigest is the stack's 20-character role-name value). It reads, writes and soft-deletes objects under `slab/`, `media/`, `slab-manifest/` and the matching `safeguards-data/` folders. It also reads the inventory reports and the bucket configuration. It never removes an object version: the action list has `s3:DeleteObject` but not `s3:DeleteObjectVersion`.

```yaml
- Sid: ReadWriteSoftDeleteRetentionPrefixes
  Effect: Allow
  Action: ["s3:GetObject", "s3:GetObjectVersion", "s3:PutObject", "s3:DeleteObject", "s3:AbortMultipartUpload", "s3:ListMultipartUploadParts"]
```